Users and Readiness are two pages in the admin view of the Claude for Government web portal, the view in which owners manage their organization. Users sits under People and gives, for every member, that member's role and seat tier. Readiness sits under Settings and reports whatever is currently preventing members of the organization from using Claude.